**Decision guide: putting a dollar figure on scrap and downtime**

The daily-production-report skill in the Claude for Manufacturing plugin prices a plant's losses as scrap × standard cost and downtime × the plant's configured cost-per-hour. Its argument is that "47 parts scrapped" does not land in a production meeting, while "$8,400 of scrap, 71% of it on one part number" does. The questions below settle what each cell of the priced-losses table holds.

**Is the scrap recorded in the same unit as the standard cost?** If so, it is priced and labelled an estimate at standard cost, as in "$180 scrap, estimated at standard cost", because the amount is exposure and not a booked loss. If not, as with `box12` against a cost per `each`, the part is left unpriced instead of converted. The quantity appears in its own unit, the dollar cell reads "unpriced — unit conflict," and the conflict is named. Two alternative prices are never shown, since both would be guesses and the larger one gets repeated. The `data-consolidate` skill applies the same rule when it joins the data.

**Which downtime rate applies?** The first one available, in this order:

1. `MFG_DOWNTIME_COST_PER_HOUR`, if set.
2. A confirmed rate in the plant profile.
3. A placeholder in the profile, labelled "placeholder rate — not confirmed."

The report names the one it used beside the priced downtime.

**What if there is no rate?** Scrap alone is priced, and the report states that downtime is unpriced. Downtime dollars are then unknown, never $0.

**Where do the quantities come from?** They are printed from the computed figures block, never typed from memory of it, so that the scrap count beside a part's dollar figure is the number that figure was multiplied from.